Microsoft's Playwright MCP server, offered as a plugin in the Claude marketplace, provides more than navigation, clicking and form filling. According to its listing, the server also offers tab management, network request inspection and console message retrieval. In addition, it includes test assertion tools, which the listing calls comprehensive, for use in end-to-end testing workflows.